Security scan verdicts for Claude plugin versions rank pass, warn, unknown, fail as strictness increases, so `unknown` counts as stricter than `warn`. A fifth value, `unspecified`, can also appear. In the compliance feed's `claude_plugin_security_scan_override_updated` events, the `scan` snapshot reports two such verdicts. One comes from the Anthropic security scan alone, and the other is an overall result that can match it or be stricter but can never be more lenient. The scan's own verdict is stored in `assessment`, and the overall one in `combined_assessment`.